**Deciding where material belongs in an initiation report**

The table of contents on Page 2 of the initiating-coverage report template, published in Anthropic's anthropics/financial-services repository, orders the report into eight main sections: Executive Summary; Investment Thesis & Risks; Company Overview; Growth Outlook & Drivers; Financial Analysis & Performance; Industry Overview & Competitive Landscape; Valuation Analysis; and Appendices & Disclosures. The headings point each kind of material to a home.

**If the material describes the company itself,** look to Company Overview. Its subsections are Business Description & History, Management & Ownership, Products & Technology, and Customers & Go-to-Market.

**If it concerns the company's results,** it fits Financial Analysis & Performance, which separates Historical Performance from Financial Projections.

**If it concerns the market or rivals,** use Industry Overview & Competitive Landscape. That heading covers Market Size & TAM (total addressable market), Competitive Analysis and Industry Trends.

**If it is a risk,** it goes under Investment Risks within Investment Thesis & Risks, where the template sorts risks into two groups. Company-specific risks number 3-5 in total, with Customer Concentration and Execution Risk on Product Roadmap as sample titles. Industry/market risks number 2-4 in total, with Regulatory Uncertainty and Intense Competition as sample titles. Each entry has a title and runs 2-3 sentences. The template's format for the first company-specific risk adds that the description should quantify the risk if possible and note mitigating factors.

The other five main sections, including Growth Outlook & Drivers and Valuation Analysis, appear on the contents page without subsections.